A content editor at a small publisher will be the one signing off on drafts from the company's AI growth agent, and she wants to know what Claude has available for handling the pile of items awaiting her. In the Revnu connector, anything to publish, post, launch or send goes to a review queue, and eight of the connector's 24 tools carry the `review_` prefix:

- `review_answer`
- `review_dismiss`
- `review_get`
- `review_list`
- `review_request_changes`
- `review_search`
- `review_send`
- `review_snooze`

Review is the largest tool group in the connector. Claude can see what is waiting for her review, while approval stays with her: she approves each item herself in the Revnu app inside Claude.